**Building a report-review tool with scanned charts plus lots of prose. Can Claude Opus 4.8 take both, and how much prose fits?**

It takes both. Claude Opus 4.8 accepts text and images as input, and what it returns is text. Its context window is 1M tokens.

In terms of prose, 1M tokens is roughly 555k words, or about 2.5M Unicode characters, on the current tokenizer. That tokenizer arrived with Claude Opus 4.7, so the estimate applies to Claude Opus 4.8. Models from before it fit about 750k words into 1M tokens, which means a sizing rule carried over from an earlier model will overestimate how much text you can send. Both word counts are approximations.